# Comparison: S2S OAuth and the chatbot flow in Zoom

Two Zoom authorization flows look alike in code and serve different purposes. The `zoom-oauth` skill of the partner-built Zoom plugin, published in Anthropic's knowledge-work-plugins repository, separates them as follows.

| | Server-to-Server (S2S) OAuth | Client authorization (chatbot) |
|---|---|---|
| Intended use | Automating Zoom tasks on one's own account | A Team Chat bot |
| App type | Server-to-Server | General |
| Grant type | `account_credentials` | `client_credentials` |
| Token expiry | 1 hour | 1 hour |
| Renewal | Request a new token | Request a new token |

S2S OAuth offers no refresh for its 1-hour token, and the skill's production pattern keeps that token cached in Redis. A bot developer is directed to the minimal S2S example, `s2s-oauth-basic.md`, because the pattern is similar. What changes is the grant type, and the bot also needs chatbot-specific scopes, which `concepts/scopes-architecture.md` covers.

That same document gives the full comparison of Zoom's two scope systems. A Classic scope has two parts, `resource:level`. A Granular scope follows `service:action:data_claim:access`, which produces names such as `meeting:read:list_meetings:admin`.

The skill's `examples/` folder holds seven files, and none is dedicated to the chatbot flow. S2S has a minimal version and a production version with Redis caching. User OAuth likewise has a minimal version and a production version built on MySQL with encryption. The other three show the device authorization flow, PKCE (Proof Key for Code Exchange) for single-page and mobile apps, and middleware that refreshes tokens automatically.